Before a headless Zoom bot subscribes to audio or video, raw data access has to be switched on, and two conditions gate that step. The meeting status must be `MEETING_STATUS_INMEETING`, and `CanStartRawRecording()` must return `SDKERR_SUCCESS`:

```cpp
auto* record_ctrl = meeting_service->GetMeetingRecordingController();
if (record_ctrl->CanStartRawRecording() == SDKERR_SUCCESS) {
    record_ctrl->StartRawRecording();
}
```

The call that enables access is `StartRawRecording()`. The partner-built Zoom plugin's `meeting-sdk/linux` skill, in its quick start for the Zoom Meeting SDK for Linux, places this logic in the `onMeetingStatusChanged` callback.